**Q: If I hand part of a task to a subagent in Claude Code, does it have to start from nothing? I've already built up a long conversation and don't want to re-explain it all.**

It doesn't have to. Claude Code 2.1.232 (August 13, 2026) turned subagent forking on by default. A fork is a subagent spawned with this type:

```
subagent_type: "fork"
```

A forked subagent inherits the full conversation, so it begins with everything already discussed, and it inherits the prompt cache too.

That release also changed where spawned agents run. In interactive sessions, agent spawns that aren't teammates began running in the background by default. Run `claude --version` to check which version you have installed.